**I want `ant` requests tagged with our team name and environment in HTTP headers. Where do those go, and how can I confirm they're sent?**

Set the `ANTHROPIC_CUSTOM_HEADERS` environment variable, with each header written as `Name: value` on its own line. The `ant` CLI adds them to its API requests, which also covers a proxy or gateway that requires a header. Run with `--debug` to see the headers that a command sends, printed to stderr:

```bash
ANTHROPIC_CUSTOM_HEADERS="X-Team: docs
X-Environment: staging" ant --debug models list
```

The variable needs the latest version of `ant`. On Claude Models on Google Cloud (Anthropic managed), the CLI ignores it, so custom headers aren't available there. Exporting it also affects other programs in that terminal that read it, including Claude Code.